**Worked example: fixing a Claude Enterprise invite sent to a mistyped address**

An administrator of a Claude Enterprise (claude.ai) organization invited `newhier@example.com` and meant `newhire@example.com`. The repair takes three Admin API calls, shown here with the Python SDK and an Enterprise Admin API key.

```python
client = anthropic.Anthropic()

for invite in client.organization.invites.list(limit=20):
    if invite.email == "newhier@example.com" and invite.status == "pending":
        client.organization.invites.delete(invite.id)

invite = client.organization.invites.create(
    email="newhire@example.com",
    role="managed",
    rbac_group_ids=["rbac_group_01UvWxYzAbCdEfGhIjKlMn"],
)
print(invite.id, invite.status, invite.expires_at)
```

**Finding the invite.** `list` calls `GET /v1/organizations/invites` with the `read:members` scope. Results arrive most recent first and mix `pending`, `accepted` and `expired` invites, which is why the loop checks `status`. The endpoint can also filter by state when `statuses[]` is passed once per state, as in `statuses[]=pending`.

**Withdrawing it.** `delete` calls `DELETE /v1/organizations/invites/{invite_id}` with `write:members`, and the link in the email stops working. Had the invite been `accepted`, the call would return 400 and the member would have to be removed instead. An `expired` invite returns 400 as well.

**Sending the right one.** `create` calls `POST /v1/organizations/invites`, which emails the invitation. The `role` is limited to `user` or `managed`, and this request needs both `write:members` and `write:rbac_groups`. If the corrected address already has a pending invite or belongs to a member, the response is a 400 that names the existing resource.

The new invite has `type: "invite"`, an `invite_`-prefixed `id`, `email`, `role`, `invited_at`, `rbac_group_ids`, a `status` of `pending`, a null `accepted_at`, and an `expires_at` that the server assigns.